Tool names such as `distance_tool`, `length_tool`, `area_tool`, `bearing_tool`, `midpoint_tool`, `centroid_tool` and `destination_tool` appear together in one Claude marketplace listing. So do `bbox_tool`, `buffer_tool`, `convex_tool`, `difference_tool`, `intersect_tool`, `nearest_point_tool` and `nearest_point_on_line_tool`, along with `feedback_tool` and `list_public_tokens_tool`. All sixteen belong to the Mapbox connector, which lets Claude build maps, dashboards and location apps with live Mapbox data.